**Lifting a constraint for an EFS apply, then putting it back**

One way to let the Terraform setup for Enterprise Frontier Safeguards (beta) customer-owned storage grant access in Google Cloud is temporary: take the blocking constraint off the project, run the apply, and reinstate it. You must repeat those steps whenever a later apply adds or replaces a grant. The alternative is to enforce `constraints/iam.managed.allowedPolicyMembers` on the project with your organization plus the required accounts, then override the blocking constraint. The constraint in question is `constraints/iam.allowedPolicyMemberDomains`, which needs such handling because it lists nothing smaller than a whole organization.